**Q: What exactly has to be in my Opus 4.8 retry so the credit from a blocked Fable 5 call counts?**

Three things are required when you handle fallback in your own client after a Claude Fable 5 classifier block:

1. Send the Claude Opus 4.8 request with the beta header `anthropic-beta: fallback-credit-2026-06-01`.
2. Pass the token from the blocked response's `stop_details` as the top-level `fallback_credit_token` parameter.
3. Keep `system`, `messages` and `tools` exactly identical to the blocked request.

The prefix cached on the Fable request is then billed at the cache-read rate instead of cache-write, so the retry costs what it would have if the conversation had been on Opus all along. Send it within 5 minutes, from the same organization and workspace.